**`tool_definition` and the cached prefix**

`tool_definition` adds a tool by appending to the end of a Claude Messages API conversation, under the `inline-tools-2026-09-15` beta header. The prompt cache reuses an unchanged prefix, and this approach touches neither the `tools` array nor any earlier message. The cache therefore still hits, and the appended `role: "system"` message is the only new input to process. One setup breaks this pattern: when `tools` contains no non-deferred tool (one declared without `defer_loading: true`), the first tool defined by value causes one full cache miss.